**Q: A client paid me a big retainer up front and I haven't invoiced yet. I'm on cash basis, but I gather month-end-prep would still flag it?**

Yes, it would. The QuickBooks reference of the month-end-prep skill, in Anthropic's small-business plugin (anthropics/knowledge-work-plugins), notes that a customer deposit or retainer is not revenue until the work is delivered. It grants that this distinction matters less for a user on cash-basis accounting, yet it still tells Claude to flag any large Deposit-type transaction that has no matching Invoice.

The flag is raised for your awareness. A large upfront retainer recorded as a Deposit, with no Invoice to match it, fits that description exactly.